**Two different Bedrock strings for Claude Opus 4.7 are floating around our repo, one starting with `global.` and one without. Is one a typo?**

Neither is a typo. Amazon Bedrock has two listings for Claude Opus 4.7, and each has its own model ID:

| Platform | Model ID |
| :--- | :--- |
| Amazon Bedrock | `anthropic.claude-opus-4-7` |
| Amazon Bedrock (bedrock-runtime) | `global.anthropic.claude-opus-4-7` |

Before deleting either string, find out which of the two each service calls. Code that goes through bedrock-runtime takes the ID with `global.anthropic.` in front, and code on the other Amazon Bedrock listing takes the one with only `anthropic.` in front. Both differ from the unprefixed `claude-opus-4-7` that the Claude API uses, so a value copied from a Claude API config is not the Bedrock ID.